**`nested` in a Claude Approvals policy file**

`nested` controls how the rules of one `.claude/approvals.yml` relate to the policy files in subdirectories below it. Claude Approvals accepts three values: `overwrite`, `inherit`, and `bypass`. The file-level default is `overwrite`, and each rule takes the file's value unless it has its own `nested` key. A rule marked `inherit` stays in force under the policy files below. A rule that has a `verdict` and is marked `bypass` applies in place of those files' rules and of the `overwrite` rules in its own file.

```yaml
  - purpose: "A change in a .claude folder takes two people."
    paths: ["**/.claude/**"]
    nested: inherit
    verdict: { claude: comments, seats: 2 }
```